**Q: One of our TRES Finance rollup rules starts in year 0001 and ends in 9999. That looks odd to me. How does the review handle those dates?**

Those are sentinel values for unbounded dates, and the tres-rollup-review skill in the TRES Finance plugin for Claude Code has an operational note on them. When a rule's `startDate` is `"0001-01-01"` or its `endDate` is `"9999-12-31"`, the skill tells Claude to omit that bound from the query. The sentinel is not passed because it may not parse.

The rule itself is fine on this point. The skill treats unbounded dates as normal and preferred, so they are not reported as a finding in the review.